`storage.googleapis.com` and `assets-proxy.anthropic.com` are two of the hosts that the firewall must allow for Import from claude.ai in Claude Desktop on third-party (3P). The first, `storage.googleapis.com`, serves the export download. The second, `assets-proxy.anthropic.com`, serves the scripts of the claude.ai sign-in and approval pages. Import contacts both only while a user signs in and fetches an export in the import wizard.